Up-front validation applies to every `fallbacks` list in server-side fallback, a Claude API beta. Before the first model runs, the API checks that the request, with settings resolved, would be valid if sent directly to each named model. A request with forced tool use needs every listed model to accept it, and the same goes for async tools and `system` messages. Images sent with `"oversized_image": "error"` are checked against all listed models too, and the target size in the error fits every one of them.